**Q: I have an `McpServer` instance in TypeScript. What's the call for adding a tool, and what goes in each argument?**

Use `server.registerTool(name, config, handler)` from the TypeScript Model Context Protocol (MCP) SDK 2.0.0 or higher. The name comes first. In the weather server tutorial, the config object holds `title`, `annotations`, `description`, `inputSchema` and `outputSchema`. The last argument is an async handler, which receives the input arguments and runs the tool's logic. Annotations are hints that a host should rely on only for servers it trusts. This example shortens the schemas and the handler:

```typescript
import * as z from "zod/v4";

server.registerTool(
  "get_alerts",
  {
    title: "Get Weather Alerts",
    annotations: { readOnlyHint: true, openWorldHint: true },
    description: "Get weather alerts for a US state.",
    inputSchema: z.object({ state: z.string().length(2) }),
    outputSchema: z.object({
      alerts: z.array(z.object({ event: z.string() })),
    }),
  },
  async ({ state }) => ({
    content: [
      { type: "text", text: `No active alerts for ${state.toUpperCase()}.` },
    ],
    structuredContent: { alerts: [] },
  }),
);
```